Which matters more for a given request, having thinking off or running at `max` or `xhigh` effort? Claude Haiku 5.5, Claude Opus 5 and Claude Sonnet 5.5 do not allow both at once. If thinking off matters more, set `output_config.effort` to `high`. If the effort level matters more, use adaptive thinking by removing `thinking` or sending `{"type": "adaptive"}`. These are the two ways out of the Claude API 400 error that reads `output_config.effort '{level}' is not supported when thinking is disabled on this model. Use effort 'high' or below, or enable thinking.`